# Worked Example: Pricing a Workload on Claude Sonnet 4.6

Prices on Claude Platform are quoted per MTok, meaning per million tokens. This example takes a daily job with 2M input tokens and 0.5M output tokens.

**Base price.** Claude Sonnet 4.6 charges $3 / MTok for input and $15 / MTok for output.

- Input: 2 × $3 = $6.00
- Output: 0.5 × $15 = $7.50
- Total: $13.50

**Through the Batch API.** Batch requests are discounted 50% on input and output alike, so the same job costs $6.75.

**On Claude Sonnet 5.6.** The current Sonnet model is priced at $2 input and $10 output per MTok. For identical token counts, the unbatched job comes to $4.00 + $5.00 = $9.00.

**With prompt caching.** Prompt caching bills writes to the cache and reads from it at their own rates. For 100,000 cached tokens (0.1 MTok) on Claude Sonnet 4.6:

| Operation | Rate | Cost |
| :--- | :--- | :--- |
| 5-minute cache write | $3.75 / MTok | $0.375 |
| 1-hour cache write | $6 / MTok | $0.60 |
| Cache read | $0.30 / MTok | $0.03 |
| Ordinary input | $3 / MTok | $0.30 |

The read rate here is 10% of base input, but that ratio does not hold for every model. Claude Opus 5.6, Opus 5.5, Sonnet 5.6 and Sonnet 5.5 charge 5%. Claude Fable 5.2, Mythos 5.2, Fable 5.1 and Mythos 5.1 charge 2.5%. On Claude Sonnet 5.6, 5% of $2 gives $0.10 / MTok, so reading 100,000 cached tokens costs $0.01.